The team behind a podcast transcription app retired an old staging server, but the credential it used to call Claude is still live and carries an unhelpful label. A developer wants her cleanup script to switch it off and mark it so nobody wonders what it was.

The Admin API can update an existing API key. In the Python SDK, from the August 26, 2026 releases on, the method is `api_keys.update` under `client.beta.organization`, with the key's `apikey_...` ID first:

```python
client.beta.organization.api_keys.update("apikey_...", status="inactive", name="New Key Name")
```

Setting `status="inactive"` deactivates the key, and `name` renames it, so a single call does both jobs. She might pass a name such as "retired staging server". The script itself authenticates with an Admin API key (`sk-ant-admin...`) in `ANTHROPIC_API_KEY`. In TypeScript the same sub-resource is spelled `apiKeys`.